**I run the numbers for a small operations team and spotted Millentic in the Claude marketplace. Is it meant for people like me, and can I just add it and start?**

It is aimed at your kind of role, but you need a Millentic account before you can use it. The Millentic connector for Claude is built for finance and operations teams who need reliable numbers and want their reporting under control. Its stated purpose is to query business data and to build dashboards, automations and internal apps. Adding the connector to Claude does not replace the account requirement, since the marketplace listing says plainly that it "Requires a Millentic account."